After months of uploading episode transcripts to Claude, the developer of a podcast production tool wants a small admin screen. It should show which files are stored, display details about one of them, and remove those that are no longer wanted.

The Claude Files API covers all three jobs. In the Anthropic Ruby SDK (version 1.64.0 or later, no beta header), `client.files` offers these methods besides `upload` and `download`:

- `list` lists the files, and supports `auto_paging_each` for going through pages of results.
- `retrieve_metadata` fetches a file's metadata.
- `delete` removes a file.

The overview table on the admin screen is therefore backed by `client.files.list`, the detail view by `client.files.retrieve_metadata`, and the remove button by `client.files.delete`.